# Cutover runbook: `claude-opus-5-5` to `claude-fable-5-2` on the Claude API

**Step 1. Confirm the retention setting.** Claude Fable 5.2 requires 30-day data retention unless Anthropic expressly authorizes otherwise. If the organization or workspace runs Claude Opus 5.5 under a legacy zero data retention (Legacy ZDR) arrangement, every Claude API request to Claude Fable 5.2 returns a 400 `invalid_request_error`. Enable 30-day retention for a workspace, or contact the Anthropic account team, before the switch.

**Step 2. Swap the ID.** In Python:

```python
model = "claude-opus-5-5"  # Before
model = "claude-fable-5-2"  # After
```

The Messages API and tool use patterns are shared by the two models. Each always thinks adaptively, meaning the model decides when and how much to think, and each answers forced tool choice with a 400 error. Those parts of the request carry over.

**Step 3. Pin the effort level.** The `effort` parameter controls how deeply the model thinks. Omitting it gives `medium` on Claude Opus 5.5 and `high` on Claude Fable 5.2. The request succeeds either way, so the shift surfaces only in cost, latency and results. Write the value explicitly.

**Step 4. Stop editing past turns.** Claude Fable 5.2 applies a prefix check to each request. Changing `system`, `tools` or earlier messages mid-conversation and then sending thinking blocks back fails the check, and the request gets a 400 error. Test multi-turn code paths before moving traffic.

**Step 5. Measure again.** Re-run the effort sweep, a comparison of effort levels on your own evals.

Teams starting from `claude-opus-5-6` can follow most of the Claude Opus 5.5 steps, because Claude Opus 5.6 has the same prices, rate limits and default effort. Code that already passes the prefix check on Claude Opus 5.6 needs no new test.